**Q: Our authorization server requires a registered client at the token endpoint. How do I register a self-hosted Claude Managed Agents deployment? Do I generate a client secret?**

Use `private_key_jwt` under the deployment's key set, the same set that verifies its workload authorization grants (the JWTs that it trades for MCP server access tokens). Choose a client ID other than the deployment's issuer URL. Allow only the JWT bearer grant type (RFC 7523) for this client, and accept each `jti` once.

The client assertion, the signed JWT that authenticates the client, has your authorization server's issuer URL as its `aud`. Its `exp` is 150 seconds after its `iat`. Pass the client ID to the deployment's operator. Registration is needed only if your server requires a client.